Secure by default is how Bradley Axen, Head of AI Capabilities at Block, described a big part of Block's security story for working with AI. In his October 8, 2026 interview with Anthropic, he said Block builds systems this way, and his example was a network allow list used instead of a deny list. Measures of that kind, he said, stop the worst kinds of problems.